When only your own engineers call Claude, say for coding help, the matching answer is **Internal use**. As soon as people outside the business use your product or service, the answer is **Customer use**; charging nothing, or giving end users no way to prompt the model, doesn't alter that. Choose with care, since the answer can apply right away. You may meet this question, plus one on whether each organization processes protected health information (PHI), in the Verification Portal before accepting the Enterprise Frontier Safeguards (beta) terms on Claude Platform.